**Writing a config validator for Claude Managed Agents. Which keys should it allow on a `memory_store` session resource, and what are the constraints?**

Allow four keys on the entry that attaches a memory store (public beta, persistent text files) through a session's `resources[]` array:

| Key | Required | Rule |
| --- | --- | --- |
| `type` | Yes | Must be `"memory_store"` |
| `memory_store_id` | Yes | The store's ID, `memstore_...` |
| `access` | No | `"read_write"` or `"read_only"` |
| `instructions` | No | At most 4,096 characters |

An omitted `access` means `"read_write"`, so have the validator flag that case if you expect a store to stay unchanged. The `instructions` value is session-specific guidance for the agent, added to the store's own `name` and `description`.